An astronomy club pays for an agent that stacks telescope photos, and the treasurer asks which kinds of waiting cost money.

For a Claude Managed Agents session with async tools, the session status decides. Runtime accrues whenever the session is `running`, even if the agent does nothing but wait for a script or for a call that the server runs. Waiting on a stacking script is therefore billed. A call that waits on the club, such as an approval, accrues no runtime once nothing else runs and the session is idle.

The case to watch follows a refusal or an error, which can stop the agent but leave its scripts open. Those scripts accrue runtime while they work, and can also accrue it while the server has paused them because the agent has a lot of unread output. Sending a `user.interrupt` ends them.